To stop everyone in a Team or Enterprise organization from publishing Claude Code session output as web pages on claude.ai, or to allow it again, an Owner changes one setting. The Owner opens **Organization settings > Artifacts** in claude.ai (claude.ai/admin-settings/artifacts) and switches the toggle labeled **Artifacts**, named after the pages it governs. When the organization doesn't allow them, Claude writes a local HTML file or says that it cannot publish.